Anthropic's accounting team uses Claude Cowork for bank reconciliations and GL-to-subledger reconciliations (GL stands for general ledger), according to Alice Fong's May 2026 article on the company's finance organization. Breaks, the items that fail to match, are classified, and reviewer commentary is drafted as a first pass. Flux analysis runs on all three financial statements. Fong adds that anyone on the team can ask Claude a question in Slack and get a sourced answer.